A data engineer, Noor, moves her Claude Code session from a pipeline repository to a dashboard repository with `/cd`, which changes the primary working directory. She notices that the warehouse tools are gone, and so is access to one shared folder, while another shared folder still works.

Both changes follow from how the move is handled. Claude Code disconnects the previous directory's project and local-scope MCP servers, along with the servers of plugins that are no longer enabled after the move. It also replaces the previous directory's additional directories, the extra folders Claude has access to, with those of the new directory.

Directories added for the session with `--add-dir` or `/add-dir` are kept. The folder Noor lost belonged to the pipeline directory's configuration, and the one that survived was one she had added with `/add-dir`.